Concrete details like error messages, specific steps and tx hashes are what let a team act on feedback, so a description should contain them. It should open with the point that matters most and read as a coherent narrative, not as a list of question-and-answer pairs copied from the conversation. Claude is given these writing instructions for the description field by `tres-request-skill-update`, the skill that handles user feedback in the TRES Finance plugin for Claude Code.